**Amazon Bedrock upstream in Claude apps gateway**

The Amazon Bedrock upstream sends Claude Code inference from a Claude apps gateway to Bedrock, and it is declared in `gateway.yaml`:

```yaml
upstreams:
  - provider: bedrock
    region: us-east-1
    auth: {}
```

An empty `auth` uses the AWS default credential chain: IRSA, an EC2/ECS task role, environment variables, or `~/.aws`. Supply the credential with IRSA on EKS, an ECS task role or an EC2 instance profile rather than static keys.